Lena is writing a progress display for her company's agent. When the agent passes a job to a specialist, she wants the screen to show who received it and what was asked, so she needs to know what that handoff contains.

In the Claude Agent SDK, the handoff is a call to the Agent tool, through which a main agent delegates to a subagent. The call carries the parameters `description`, `prompt` and `subagent_type`, for example:

```json
{
  "description": "Analyze hiring impact",
  "prompt": "Analyze the financial impact of hiring 5 engineers...",
  "subagent_type": "financial-analyst"
}
```

Here `subagent_type` names the subagent defined in `.claude/agents/financial-analyst.md`, `prompt` holds the request and `description` is a short label for the task. The main agent makes this call itself when it decides to use a subagent. Before claude-agent-sdk 0.2 the tool was named `Task`.